The Output.ai plugin, a workflow development toolkit for Claude Code, adds 5 specialist agents according to its Claude marketplace listing. They are a planner, a builder, a debugger, a prompt writer and a quality reviewer. Each name marks one role, so the set spans planning, building, debugging, prompt writing and quality review.